Gareth maintains an internal plugin that the company's laptops turn on for everyone. The plugin includes a local MCP server, and since the administrators restricted local servers, it no longer starts in Claude Code for signed-in developers.

While **Allow local MCP servers** is off in the Enterprise Admin Console, having the computer's managed settings turn on a plugin isn't enough to start the plugin's local server. The server needs a `serverCommand` entry in the computer's `allowedMcpServers` list. If the console's JSON has an `allowedMcpServers` list, the entry goes in that list instead.

Servers in `managed-mcp.json` have a related condition: one that has `${VAR}` in its command or arguments needs an entry in the same list. Gareth should ask his administrator which list is in use and have the entry added there.